Anthropic's plugin directory, where developers submit Claude plugins to be listed, reads each plugin from a repository on github.com. A plugin is a folder that packages skills, MCP connectors, commands, and agents, and that folder goes in a GitHub repository. One visibility condition applies: the repository must be public before the plugin's listing goes live in the directory.